**The risk in delegating group setup**

Team leads at a marketing agency keep asking Sofia, the Owner of their Claude Enterprise organization, to create groups for new client teams. She considers letting all twelve leads do it themselves.

The permission that would allow this is Identity & Access set to "Can manage" on a custom role's Permissions tab, and it reaches well past creating groups. A role with that level can create and edit groups and roles, including its own role definition. It can also turn on Owner access (beta), which gives a custom role all the admin permissions of an Owner. Any lead holding the permission could expand their own access.

Sofia can't narrow the grant to groups alone, because Manage covers the entire area. She should reserve it for trusted security and IT administrators and route the leads' requests to them.